Tracking model usage across an enterprise and mapping how identities relate to one another are both possible through an integration built on the Claude Compliance API. The platform behind that integration is Wiz. The Compliance API, which Claude Enterprise plans and Claude Platform customers can use, supplies Claude activity data to security tools, and the data that is accessible differs between those two products.